**The stored spelling of a project tag key**

The stored spelling of a tag key is the one that Usage and Cost Analytics API rows display in beta reports by project tag. Code has to look up the value under that spelling; any other spelling comes back with no tag value on every row. The other cause of an all-blank result is a request that doesn't group by the dimension. When both are ruled out, turn to the expected reasons why some rows have no project or no tag value.